**Worked example: steering thinking in a support agent on the Claude API**

A developer runs a support agent with adaptive thinking, the mode in which Claude determines how much reasoning each request needs. She has two goals: careful reasoning after tool lookups, and quick replies to simple questions.

For the first goal she uses the prompt, which can steer thinking both before a response and between tool calls (interleaved thinking):

```text
After receiving tool results, carefully reflect on their quality and determine optimal
next steps before proceeding. Use your thinking to plan and iterate based on this new
information, and then take the best next action.
```

The second goal takes more diagnosis. Under adaptive thinking, Claude reasons more when the query is harder or the `effort` level is higher, and how often it answers easy queries directly varies by model. Her system prompt is long and intricate, which can itself make Claude think more often. The general remedy is an instruction that reserves thinking for problems where it meaningfully improves quality, typically multistep ones, and ends with "When in doubt, respond directly."

Her agent, however, runs on Claude Fable 5.2 at `high` effort. At that level and above, Claude Fable 5.2 and Claude Mythos 5.2 think before almost every reply. An instruction to answer without deliberating also didn't stop Claude Fable 5.2 from thinking at `medium` effort and above when Anthropic tested it. She therefore lowers the effort level instead of adding the instruction.

Had the agent used Claude Sonnet 5.6, she would try `low` effort first, then add the prompt tested on that model for a further reduction.